# Scenario: a custom web search provider delivered by bootstrap in Claude Desktop

An IT team wants Claude Desktop users to search the web through a custom provider rather than Brave, Tavily or Exa. The team also prefers bootstrap, in which configuration is delivered remotely as JSON.

**The bootstrap keys.** Three MDM keys, the flat names deployed through a plist or the registry, handle this, and all came in v1.10628.0 (2026-06-02). `bootstrapUrl` is the string with the bootstrap config URL. `bootstrapOidc` is the object with the bootstrap OIDC parameters. `bootstrapEnabled` is the boolean switch for using bootstrap config.

**The search entry.** Managed web search is configured as a managed MCP server. Since v1.15962.0 (2026-06-25), the `server` field of a `managedMcpServers` entry has accepted `"websearch"`. In JSON the list is called `mcp.managedServers`:

```json
{
  "mcp": {
    "managedServers": [
      {
        "name": "Web search",
        "server": "websearch",
        "provider": "custom",
        "headers": { "<header-name>": "<string>" },
        "customUrl": "<string>"
      }
    ]
  }
}
```

`customUrl` appears because the provider is `custom`. If the team later switched to `brave`, `tavily` or `exa`, it would drop that field. `headers` maps header names to string values.

**Keys the team should not confuse with this.** Release v1.8089.0 (2026-05-19) added `builtinToolPolicy`, an object for the built-in tool policy, `orgPluginSettings`, an object for organization plugin settings, and `modelDiscoveryEnabled`, a boolean for model discovery. The search provider is chosen in the managed server entry, not in those keys.

**Version check.** The `"websearch"` value is the newest piece of the plan, so v1.15962.0 is the first release with everything it uses.